# Leaving the caller's request alone in the Anthropic Ruby SDK

The `anthropic` gem is the official Ruby SDK for the Claude API. The CLAUDE.md file in its repository, anthropics/anthropic-sdk-ruby, opens its list of common mistakes with rewriting or second-guessing a request. Contributors are told not to validate, hoist, merge, reorder or drop any part of what the caller built. The SDK transforms input only as far as the API spec specifies and sends the remainder verbatim, leaving the API to answer with an actionable 400 when something is wrong. The options `extra_body`, `extra_headers` and `extra_query` are there so that power users can always send what they need.

One kind of change falls outside the rule. The Bedrock and Vertex clients translate requests in `adapt_request`, which moves `model` into the URL and puts `anthropic_version`/`anthropic_beta` into the body. CLAUDE.md classes this protocol translation as mapping, not rewriting.

A related mistake is deciding what a model can do from its ID. Lists of model names go stale on the next launch, and they rarely cover the spellings that Bedrock and Vertex use. The recommended alternatives are an explicit option or simply sending the request. Two exact-match tables, both mirrored from the other SDKs, are the accepted precedents: `Client::MODEL_NONSTREAMING_TOKENS` and `Resources::Messages::MODELS_TO_WARN_WITH_THINKING_ENABLED`.

Prose gets scrutiny as well as code. When a doc comment, an error message or a pull request description states that "the API rejects X" or "model Y requires Z", the statement has to be checked against the official Claude API docs. A third-party page or a bug report is not an acceptable basis for such a claim.